What you type or upload into some AI tools is used to train future models. That possibility is a privacy consideration that AI newly brings to a small business. Because only some tools do this, the choice of tool matters, and Claude Academy's AI Fluency for Small Businesses course teaches learners to state their privacy concerns and judge each AI tool by its data handling policies.